**Questions to ask before connecting an app to Claude**

**Where can I use connected apps?**
Connected apps, meaning outside services such as Instacart or Booking.com that you link to Claude, work on Claude, Claude Desktop, and Claude for iOS/Android. One caveat applies to phones: installing an app on mobile is currently in beta.

**What am I granting when I connect?**
You give Claude access to the app on your behalf.

**Will my data from the app be used for training?**
No. Data from a connected app isn't used to train Claude's models.

**Can the app read my chats with Claude?**
A connected app has no view of your other conversations.

**Could Claude buy or book something without telling me?**
It won't, because Claude doesn't transact on its own. Any booking, purchase or reservation made on your behalf is preceded by a check with you. Where a connected app includes a booking or purchase flow, nothing is finalized until you have confirmed the details. If Claude starts building an Instacart cart for a dinner, for instance, the purchase still waits for your confirmation.

**How do I end the connection if I change my mind?**
Disconnecting is possible at any time. Open Customize > Connectors, locate the app, and disconnect it. Claude's access to the app ends immediately.